Starting a complete ONLYOFFICE Document Editor demo or sample from nothing means scaffolding a project and making the reusable backend versus sample UI decision. For v8.2.0+, the ONLYOFFICE Developer Tools plugin in the Claude marketplace has a skill that guides the generation of such an integration as a whole. It is listed under the name `doceditor-integration`.